**Am I sending every prompt twice for no reason?**

*My coworker's C# wrapper calls the Claude API once for the answer and once more in "raw" mode to grab headers. That seems wasteful. Is it required?*

The second call is unnecessary. In the Anthropic C# SDK, a single request made through `WithRawResponse` gives you the HTTP details and the parsed body. Headers come from `TryGetHeaderValues`, the request id from `RequestID`, and the familiar `Message` from `Deserialize()`:

```csharp
using var response = await client.WithRawResponse.Messages.Create(new MessageCreateParams
{
    Model = "claude-opus-5-6",
    MaxTokens = 1024,
    Messages = [new UserMessageParam { Content = "Suggest a name for a cat." }],
});

if (response.TryGetHeaderValues("anthropic-ratelimit-requests-remaining", out var values))
{
    Console.WriteLine(string.Join(", ", values));
}
Console.WriteLine(response.RequestID);

Message message = await response.Deserialize();
Console.WriteLine(message.ID);
```

Here `client` is an `AnthropicClient`. Once `Deserialize()` has been awaited, `message.ID` is available to read.